`POST /v1/agents/{id}` updates an existing agent in Claude Managed Agents. When the update actually changes the configuration, the platform records a new immutable version of that agent. Sessions, the individual runs that reference an agent, can pin to one version for reproducibility by using the object form of the `agent` field, `{type: "agent", id, version}`. The string shorthand, such as `agent: "agent_abc123"`, takes the latest version. Sessions already running keep the version they were pinned to when they were created.